A junior analyst at an investment bank has revenue, gross profit, EBITDA and free cash flow for three public companies of very different sizes. She wants to compare how much of each sales dollar each one keeps. The comps-analysis skill, part of the market-researcher plugin in Anthropic's financial-services GitHub repository, teaches Claude to build comparable company analyses, and it defines three margin ratios that fit her task:

```excel
Gross Margin = Gross Profit / Revenue
EBITDA Margin = EBITDA / Revenue
FCF Margin = Free Cash Flow / Revenue
```

All three use revenue as the denominator, so each result is a share of sales rather than a raw amount. EBITDA is earnings before interest, taxes, depreciation and amortization, and FCF is free cash flow. The skill's example template shows AMZN with revenue of 638,100 and EBITDA of 152,600 in USD millions, giving an EBITDA margin of 23.9%.